To reference the client class or the top-level options when calling the Claude API from C#, a source file imports the shortest namespace in Anthropic's official C# SDK. No `.Models` or `.Helpers` suffix is involved. The client class is `AnthropicClient`, and the namespace that holds both it and the top-level options is simply `Anthropic`:

```csharp
using Anthropic;
```